Swapping two labels on an eval row changes where it appears in a hillclimb report (claude-api skill, state schema v2). A row labeled `["sql", "hard"]` is grouped with the other `sql` rows, whereas `["hard", "sql"]` puts it in the `hard` cluster and leaves `sql` as a secondary filter. Position counts because these labels live in the ordered `tags` array of `Example`, whose first entry drives grouping. Schema v1 had a single `category` field for this, and `tags` took its place.